One colleague may need to edit a deck made in Claude while another should only comment on it. The creator can set that per person on desktop or web, adding each by name or email with view, comment or edit access; for docs the choices are view and edit. A link can instead open the work to the whole organization. Recipients must have a Claude account, and until any sharing is set up the work stays private. These controls cover the design, deck and doc artifacts that Claude creates on paid plans.